**Q: I'm budgeting for prompt caching on Claude Sonnet 4.6. I figured writing to the cache costs the normal input rate and only reads are priced differently. Right?**

Writes have their own prices, and both are above the model's $3 base input rate per million tokens (MTok). The prompt caching rates for Claude Sonnet 4.6 are:

| Operation | Price |
| :--- | :--- |
| 5-minute cache write | $3.75 / MTok |
| 1-hour cache write | $6 / MTok |
| Cache read | $0.30 / MTok |

The saving comes from reads, which on Claude Sonnet 4.6 cost 10% of the base input price. That percentage should not be carried over to other models, because the cache read rate differs by model.